Priya maintains an internal code review bot and wants it to work through a task over several steps while she watches the progress scroll by. She has installed the Claude Agent SDK but does not know which function starts the work.

The function she needs is `query`, the SDK's main entry point. Calling it creates the agentic loop, the cycle in which Claude thinks, calls tools and looks at the results. `query` returns an async iterator, so messages stream in while Claude is still working. Python code reads them with `async for`, and TypeScript code reads them with `for await`.

```python
import asyncio
from claude_agent_sdk import query, ClaudeAgentOptions


async def main():
    async for message in query(
        prompt="Add docstrings to all functions in utils.py",
        options=ClaudeAgentOptions(
            allowed_tools=["Read", "Glob"],
            permission_mode="acceptEdits",
        ),
    ):
        print(message)


asyncio.run(main())
```

```typescript
import { query } from "@anthropic-ai/claude-agent-sdk";

for await (const message of query({
  prompt: "Add docstrings to all functions in utils.py",
  options: { allowedTools: ["Read", "Glob"], permissionMode: "acceptEdits" }
})) {
  console.log(message);
}
```